According to the logs of an internal IT helpdesk bot, Claude sometimes "found zero tools." Sana, who owns the bot, discovered that her code treated a missing list as an empty one and was hiding real failures.

A failed lookup has its own shape in the Claude Messages API. The `content` of a `tool_search_tool_result` block, the block reporting on Claude's tool search, can be a `tool_search_tool_result_error`. That object has no `tool_references` list. It has an `error_message`, which may be null, and an `error_code` that is `invalid_tool_input`, `unavailable`, `too_many_requests`, or `execution_time_exceeded`.

Sana now separates the two outcomes in Python, working on the parsed block:

```python
c = block["content"]
if c["type"] == "tool_search_tool_result_error":
    detail = c["error_message"] or "no message"
    print(f"tool search error {c['error_code']}: {detail}")
else:
    print(len(c["tool_references"]), "tools found")
```